**Rolling back Claude Desktop on Amazon Bedrock devices**

Before returning a device to an older Claude Desktop release, an administrator should find out whether its user has continued a Claude Code session that was saved on a Linux or macOS SSH host. If so, the device shouldn't be rolled back, because an older release opens such a session and skips the checks meant for it. The feature in question is `/resume` for SSH hosts on Amazon Bedrock, which requires Claude Desktop 6.28899.6 or later.